**Q: We're rolling out auto mode in Claude Code. Does telemetry record what the classifier thought of each tool call?**

From Claude Code v2.1.301 on, the `claude_code.tool_decision` OpenTelemetry event has a `classifier_verdict` attribute. It holds the auto mode classifier's verdict for the call or, when no verdict came, the reason Claude Code denied it. The four values are `"allow"` (approved), `"block"` (blocked), `"no_verdict"` (the check gave nothing usable) and `"unavailable"` (the classifier request failed).

You can also see it outside auto mode, on plan mode calls when the classifier reviews commands in plan mode. It isn't on every event. For example, it is absent when an allow or deny permission rule decided the call.